**So I've got a product brief sitting here and no idea how to turn it into something a creator would naturally say on camera. Can UGC Video Ads Skills - Automations.app help with that?**

It can, through the `ugc-creator-script` skill. This skill in the UGC Video Ads Skills - Automations.app plugin, listed in the Claude marketplace, plans or drafts conversational scripts for user-generated content (UGC) video ads. It works from a supplied product brief, so the one you already have is the starting input. The listing also says that the skill uses an authentic creator voice, timed beats, evidence and a clear CTA (call to action). Recording the script is a separate step, because the plugin is instruction-only.